# Review comments on a cloud-linking runbook

A colleague drafted an internal runbook for linking cloud accounts in the Claude Platform Verification Portal. Four lines drew comments.

> “AWS verification fails and the portal’s causes don’t match: give up.”

One check is missing. Ask the AWS admins whether a resource control policy blocks principals from outside the AWS organization when they try to assume roles.

> “Google Cloud says ‘do not belong to a permitted customer’: rerun immediately.”

Rerunning comes last. This error, which can also read “not in permitted organization”, comes from a domain-restricted sharing policy that limits IAM grants to the organization’s own members. The Google Cloud organization admins must first let the project grant a role to Anthropic’s verifier service account, whose name is in the command. Where the policy accepts only whole organizations, get the ID to allow from the Anthropic account team. Add that the policy change can take up to 15 minutes to apply.

> “‘You have view-only access here’: change organizations until the button shows.”

Remove this line. You can’t move a link after making it from another organization. The missing **Link account** button means that the task goes to an admin of all the organizations linked to ours in the portal, or to Anthropic support.

> “Refresh says ‘Couldn’t verify access’: relink, and copy the Google Cloud number from the list.”

The value is wrong. On the **Linked accounts** page, click **Link account** and enter the same account, which for Google Cloud means the project ID and not the listed number. Then run the displayed setup, click **I’ve granted access**, and click **Verify**.